While browsing a bucket tied to a Claude-based insurance claims assistant, an engineer finds new Parquet files arriving every day in folders that no application of his writes to. He suspects a stray job.

They are S3 Inventory reports, which list a bucket's objects. The Terraform setup file for an Enterprise Frontier Safeguards (EFS) customer-held Amazon S3 bucket on Claude Platform creates four inventory configurations:

| Name | Prefix covered | Destination prefix |
|---|---|---|
| `anthropic-slab` | `slab/` | `inventory` |
| `anthropic-media` | `media/` | `inventory` |
| `anthropic-safeguards-slab` | `safeguards-data/slab/` | `safeguards-data/inventory` |
| `anthropic-safeguards-media` | `safeguards-data/media/` | `safeguards-data/inventory` |

All four run on a `Daily` schedule, use the `Parquet` format, and set `included_object_versions = "All"`, so noncurrent versions are listed too. The reports are delivered into the same bucket that they describe, and Anthropic's maintenance role reads them there. The engineer should leave these configurations in place.